One to three sentences is the space allowed for justifying a privacy triage decision, and the content shifts with the outcome. If the activity must stop, the text names the specific policy commitment or principle it conflicts with. Where a Privacy Impact Assessment (PIA) or data protection impact assessment (DPIA) is needed, the text says what creates that obligation, and for a PROCEED result it says why the activity is safe under current policy. These rules govern the Reasoning field of the privacy-legal use-case-triage skill in Anthropic's claude-for-legal repository.